**Q: Turns out our Claude in Microsoft Foundry deployment is hosted on Azure. Can I follow the usual user profile setup anyway?**

Not on your own. The documented steps for Claude in Microsoft Foundry (creating profiles in a Claude API organization, having the organization that holds your Foundry resource linked to it, and sending the ID in the `anthropic-user-profile-id` header) are written for deployments hosted on Anthropic. For a deployment hosted on Azure, contact your Anthropic account team first, and don't send any user profile IDs from it until you have done so.